Managed Agents is the one API listed as supporting Claude's cloud sandboxes, the isolated containers that agent sessions get from `type: cloud` environments. Its availability entry reads:

| API | Status | Models |
| --- | --- | --- |
| Managed Agents | Beta | All models |

This entry holds without differences for the Claude API, Claude Platform on AWS and Claude Models on Google Cloud (Anthropic managed).